A cloud account that hosts a customer-owned storage bucket for Enterprise Frontier Safeguards (beta) is best dedicated to the job. Anthropic recommends one that contains only this Amazon S3 bucket and that no other Anthropic organization has used for customer-owned storage. An account holding other buckets is also permitted. In either case, no automation may delete the bucket, its key, or the roles, because the bucket stops working if any one of them is removed. Ask the team that manages the account, as some test accounts run a cleanup job.